**Q: If I type 'skip' when the clinical-trial-protocol skill offers a custom template upload, my understanding is that the metadata still records that, just without any file details. Correct?**

Correct. In the clinical-trial-protocol skill from anthropics/healthcare, `waypoints/intervention_metadata.json` tracks a custom protocol template in the `user_provided_template` object, which has four fields:

```
"user_provided_template": {
  "provided": true or false,
  "file_path": "Full path to the user-provided template file (if provided)",
  "file_name": "Original filename (if provided)",
  "notes": "Any notes about the template source"
}
```

When the user skipped the template upload, the skill tells Claude to set `provided` to `false` and to omit both `file_path` and `file_name`. When a template was supplied, those two fields hold its full path and its original filename.